**Got an access token back from Okta. Before wiring it to the Claude API, which claims should I eyeball?**

Check three. For a service app using the `client_credentials` grant, a token meant for Workload Identity Federation (the exchange of an Okta JWT for a short-lived Anthropic token) should look like this, with example values for the first two:

```json
{
  "iss": "https://acme.okta.com/oauth2/aus1a2b3c4d5e6f7g8h9",
  "sub": "0oa1b2c3d4e5f6g7h8i9",
  "aud": "https://api.anthropic.com"
}
```

Okta sets `iss` to the authorization server's issuer URL and `sub` to the service app's Client ID. The `aud` claim reflects the audience configured on your custom authorization server. Anthropic validates it against the fixed value `https://api.anthropic.com`, so correct the server's audience setting if you see anything else.